Raj locked down his runners with a list of permitted tool servers, yet new sessions still show `add_repo` and `list_repos`. He runs a Claude Code self-hosted environment, which is in public beta on Team and Enterprise plans.

These tools come from `claude-code-remote`, the MCP server that Anthropic's control plane attaches to cloud sessions. Blocking it with an `allowedMcpServers` list, a `managed-mcp.json` file or the `disableSideloadFlags` setting still lets new sessions load its repository tools, which can include `add_repo`, `check_repo_access`, `list_repos` and `register_repo_root`. Deny rules for the server's three names remove them. This requires Claude Code v2.1.301 or later:

```json
{
  "permissions": {
    "deny": [
      "mcp__Claude_Code_Remote",
      "mcp__claude-code-remote",
      "mcp__bf7c680d-5fdc-5ef4-b4a0-abadb619bf0a"
    ]
  }
}
```